**SDK thread helper: handling of `thread_not_found`**

The SDK thread helper for Claude API message threads (beta) responds to a 404 `thread_not_found` by sending the replay itself, once. A replay is a new create request holding the full conversation, and the helper leaves the `cache_control` breakpoints of earlier turns out of it. One hazard remains: the request can include a response that stopped with `schema_enforcement_failed`, and such a response should not be part of a replay.